**Q: I write songs for a living. I assumed Anthropic's creative course was really for visual artists. Would a musician get anything out of it?**

Musicians are part of the intended audience. The Claude Academy course "AI Fluency for creative work" is meant for creators, writers, illustrators, designers, musicians, and other makers, so it reaches well beyond visual art. What it builds are practical skills for collaborating with AI, organized around the 4D Framework. The four Ds are Delegation, Description, Discernment, and Diligence, and the course develops them for songwriters as much as for designers or illustrators.